**Credentials in the build-connector skill**

Anthropic's Small Business plugin, published in the GitHub repository anthropics/knowledge-work-plugins, includes a skill called build-connector, a set of instructions for Claude on linking a business owner's tools through connectors. The skill's reference file, `gotchas.md`, catalogues the ways this work goes wrong. It opens by observing that several of the failure modes are security issues and that "the owner will not be thinking about any of them."

The failure the skill ranks as most serious is asking the owner to paste a password. Its reasoning has two parts. A password typed into a conversation is a credential sitting somewhere it was never meant to be, and a password usually opens far more of the system than the integration requires.

The rule that follows is "Tokens and OAuth only." The skill's model reply, written for an example connection to ServiceTrade, reads:

```
This needs a read-only API token, not your login. Create one under
Settings → API, then add it through the connector settings — don't paste it
here.
```

Some systems offer nothing except password authentication. In that case the skill has Claude say so plainly and leave the decision to the owner, who now knows the situation, instead of engineering a way around it.

Two further rules concern where a credential lives and whose it is. Every credential, whatever its type, belongs in the platform's own credential storage and never in a file, a prompt or a URL. Where the platform supports it, the connector should also run under a dedicated integration user, or a scoped token tied to one, in place of the owner's username and password or personal OAuth session. Access attached to the owner's own login cannot be revoked later without locking the owner out of the account.